A Mac user in a third-party (3P) Claude Desktop deployment who stored files inside a plugin's folder and can't find them has somewhere to check. Under a change in v20.24353.0, released on 2027-01-05, plugin copies whose last use was before January 15 are retained until March 15. Their location is `~/Library/Caches/claude-hostloop-plugins`.